One thousand file URIs is the most that a batch manifest can list, and ten items is the cap on each of the two glob filters, `include_globs` and `exclude_globs`. A batch job could therefore carry up to 10 entries in each filter. These numbers apply to Zoom AI Services Scribe batch jobs, and they are reported as current limits observed in Zoom's sources by the API reference of the partner-built Zoom plugin in Anthropic's knowledge-work-plugins repository.